Five types of document that a team can hand over while setting up Anthropic's AI Governance plugin are logged with where each one lives, when it was reviewed and any notes. They are the AI/acceptable use policy, a reference impact assessment, a key vendor AI agreement, the model inventory and the allowlist/blocklist. The log has these columns:

```
| Doc | Location | Date reviewed | Notes |
```

In the `ai-governance-legal` practice profile template, this is the Seed documents table.